A junior analyst at an insurance company is preparing slides for a vendor committee. One member asked a basic question at the last meeting: the proposal keeps mentioning a name for the AI, but is it a single program, a company, or something else, and how does its maker characterize it?

The name is Claude, and Anthropic's financial services guide to building autonomous AI agents supplies a short description. It calls Claude "Anthropic's family of state-of-the-art foundational models designed for safety and reliability." The analyst can draw three points from that wording. Claude comes from Anthropic. It is a family of foundational models, not one model. Safety and reliability are named as its design aims. Since the words are Anthropic's own description of its product, the slide should attribute them to Anthropic's guide.